**What comes back when I retrieve a spend limit increase request?**

*Q: Before I write the parsing code: what kind of object does the Claude API hand back from Get Spend Limit Increase Request, and which keys sit at the top level?*

Calling `GET /v1/organizations/spend_limit_increase_requests/{spend_limit_increase_request_id}` in the Claude API returns a `SpendLimitIncreaseRequest` object. Anthropic's example 200 response has ten top-level fields:

- `id`
- `actor`
- `created_at`
- `period`
- `resolution`
- `resolved_at`
- `resolved_by`
- `spend_summary`
- `status`
- `type`

In that example, `type` is set to `"spend_limit_increase_request"`. The object name is written as `SpendLimitIncreaseRequest`, while the `type` value in the JSON is lowercase with underscores. This list reflects the example response, which shows an approved request.